**Schedule and Create with Claude: setting up a scheduled task**

The Schedule button confirms a scheduled task, a job Claude runs on a regular schedule. Start by describing the task to Claude and saying how often it should run. Review what Claude proposes, then click Schedule. If Claude doesn't propose a schedule, open Scheduled, click New task, then click Create with Claude. After creating the task, open it and check its approval mode, because a new task may be set to act without asking.